A security analyst has written detailed review rules for third-party plugins and wants the automated reviewer to use them. He also wants to know which sites the scanner will fetch code from.

Both are inputs of the `scan-plugins` action in anthropics/claude-plugins-community. The `policy-prompt` input defaults to the bundled `policy/prompt.md`, which is intentionally minimal, and it can be overridden with a repo-local file:

```yaml
        with:
          anthropic-api-key: ${{ secrets.ANTHROPIC_API_KEY }}
          policy-prompt: .github/policy/prompt.md   # repo-local, synced from private source
```

The README advises keeping the detailed prompt in a private location, so that detection logic isn't published alongside the scanner, and taking it from a trusted ref rather than from the change under review.

His second question is answered by `allowed-hosts`, an SSRF (server-side request forgery) allowlist applied when the action fetches each plugin's pinned SHA. Its default is `github.com gitlab.com bitbucket.org`.